A helpdesk product lets Claude fill in support tickets by calling a tool. Agents want to watch the ticket's arguments appear live in a side panel. The developer tried reading `partialJson` from the streamed fragments and got no useful value.

The spelling is the problem. In the Claude PHP SDK, pieces of tool input arrive as an `InputJSONDelta`, a delta (incremental fragment) carried on a stream event. Its property is `partialJSON`, with `JSON` in capitals:

```php
// Inside foreach ($stream as $event), when $event->delta is an InputJSONDelta:
echo $event->delta->partialJSON;
```

Reading this property suits the live side panel. To run the tool, the helpdesk should take the parsed input from the complete message that `MessageAccumulator` builds from the stream. That input comes back empty when it isn't valid JSON, so it has to be validated before use.